**What do pass and fail look like on the request right after a summary swap, and how do I find the guilty block?**

Assume the request follows a Claude API compaction (beta), runs on a model with the preserved-thinking prefix check such as Claude Fable 5.1, and sets `thinking.block_binding.prefix_mismatch_behavior` to `"error"`.

A pass is a 200 response with an empty `input_transformations` array, which shows that no thinking block failed the check or was dropped. A fail is a 400 error stating that the block is bound to a different conversation. Read the very start of that message, because it gives the path of the first block that failed. The setting requires the `thinking-binding-controls-2026-08-01` beta header alongside `compact-2026-09-04`.